A moving company's Python developer scattered yes-or-no prompts through each keyboard method of the driver that fills in crew schedules. The beta computer toolset in the Claude Python SDK has one place for this: a `confirm` callable passed to the driver class, here `MyDesktop`.

```python
from anthropic.tools.computer import BetaComputerConfirmContext

ASK_FIRST = {"type", "key", "hold_key"}


def confirm(context: BetaComputerConfirmContext) -> bool:
    if context.member not in ASK_FIRST:
        return True
    detail = shown(context.input.to_dict())
    return ask_user(f'Allow the "{context.member}" tool with this input?\n{detail}')


desktop = MyDesktop(display, confirm=confirm)
```

`context.member` is the tool's name, and `context.input.to_dict()` gives the call's input. `ask_user()` is the developer's own prompt, whose answer decides the call, and `shown()` is a helper in the developer's code that prepares the input for display. One caution applies: any tool outside `ASK_FIRST` runs without a question, and that covers clicks and any tool added to the driver later.